**Questions and Answers About Supermetrics and Claude**

*How fast did the Supermetrics Claude connector grow?*
Anthropic's case study reports average month-over-month growth of 250% in active users since the connector's February launch. Mikael Thuneberg, founder and co-CEO of the marketing data company, said its Claude product gained popularity faster than anything it had launched before.

*Can the connector change campaigns, or only report on them?*
It can do both. The case study notes that most data platforms stop at reading campaign data, while Supermetrics also built write actions. Through a conversation with Claude, marketers create and edit campaigns on Google Ads, Meta, Microsoft Advertising, TikTok, LinkedIn and Snapchat. A human must approve before anything goes live.

*What changed for customers?*
Supermetrics reported daily pacing checks arriving in Slack, anomaly alerts catching a click-through drop before a client asked, and teams moving from weekly to daily optimization. It said solo marketers and small teams with no data specialist received the same capabilities as other customers.

*Does Supermetrics use Claude itself?*
Yes, across the company. Engineers default to Claude Code and go to Claude first in an incident, when it searches metadata and logs for what broke. Cowork covers internal workflows, reporting and research. CTO Duleepa Wijayawardhana explained, "If we're asking marketers to trust AI with their decisions, we have to prove we trust it with ours first."

*What is Supermetrics Studio, and what was planned after it?*
Studio, recently released when the case study appeared, makes marketing analysis shareable and editable by clients. The planned next step was monitoring every channel's performance, forming recommendations and acting within marketer-set guardrails, rather than Claude waiting to be asked.